**One of our Claude Enterprise MCP tunnel installs prints nothing for its CA fingerprint. Can I ignore it when deciding which CA to revoke?**

Not if it has ever connected to this tunnel. A proxy can use an old certificate authority (CA) that the command doesn't print. Add the old fingerprint from your records to your in-use list when:

* An install that ever connected prints nothing, or a fingerprint an Owner can't find under **Certificates**.
* A CA replacement failed or is unfinished, or a CA was lost, and a proxy, even on an added host, might still serve the old server certificate.

Without a record in either case, revoke nothing and contact your Anthropic account team. Research preview tunnels need release 3.0.0 or later.